An engineering manager, Olu, is estimating a quarter's work. One of his developers finished a training project that involved writing both ends of a tool connection for Claude, and has now budgeted time for both ends in production too.

The estimate is probably too large. In real-world projects, developers typically implement either an MCP client or an MCP server, not both. A server alone exposes a service's capabilities to AI models; a client alone connects to existing MCP servers built by other developers.

The chatbot project in the Claude Academy course "Claude with Google Cloud's Vertex AI" builds both components purely for educational purposes, to show how they communicate and work together. Olu should ask which role the product plays, offering capabilities or consuming someone else's, and plan for the matching side of MCP.